**Why is there still older data in our S3 bucket after 28 days?**

*Looking through the Amazon S3 bucket we use for Enterprise Frontier Safeguards on Claude Platform, I see items older than four weeks. Wasn't everything supposed to be gone by day 28?*

Not everything leaves on that schedule: old versions and some objects stay in the bucket longer. The general rule for Enterprise Frontier Safeguards (EFS, in beta) on Claude Platform with Amazon S3 is that Anthropic deletes a Sealed Safety Data object once everything in it is past the retention period, which is up to 28 days after the request. Sealed Safety Data means prompts, responses, and model reasoning encrypted in Anthropic's format. Because of that exception, the 28-day figure doesn't mean that every older item has left the bucket.